**Q: I've gone back and forth on one section with Claude under the doc-coauthoring skill, and the edits are now tiny. Does the workflow have any rule for that point?**

It does. The doc-coauthoring skill (`skills/doc-coauthoring/SKILL.md` in Anthropic's anthropics/skills GitHub repository) includes a quality check in Stage 2, Refinement & Structure, the stage where a document is built section by section. After 3 consecutive iterations on a section with no substantial changes, the skill tells Claude to ask you whether anything can be removed without losing important information. Once the section is done, Claude is to confirm that it is complete and ask if you are ready for the next one. The same routine repeats for every section.